An online bookstore patches and restarts its servers every Sunday night. The operations engineer worries that a restart will cut off the cataloguing agent mid-task, so she has started writing a wrapper script that waits for quiet moments before stopping it.

The agent's tools run through the `ant` CLI worker for a self-hosted Managed Agents (beta) environment:

```sh
ant beta:worker poll --environment-id env_... --workdir /workspace
```

This command already handles orderly shutdown. On SIGTERM or SIGINT, `ant beta:worker poll` drains its in-flight work and then exits cleanly. Both signals behave the same way, so a service manager's SIGTERM and an operator's Ctrl-C each get the draining exit. In place of the wrapper, the maintenance job sends SIGTERM to the worker and waits for the process to end before restarting the machine.